**Q: Getting the body as text from a raw response in `anthropic` Python 1.x: property or method? And where did `.content` go?**

Method. A `.with_raw_response` result in the 0.x `anthropic` Python SDK had `.text` and `.content` properties. Version 1.x replaces them with methods, and the change applies to sync clients as well as async ones. `r.text` becomes `r.text()`. `r.content` also changes its name and becomes `r.read()`. On async clients such as `AsyncAnthropic`, both calls are awaited.

```python
# sync client (APIResponse)
r = client.messages.with_raw_response.create(...)
body = r.text()          # was r.text

# async client (AsyncAPIResponse)
r = await client.messages.with_raw_response.create(...)
body = await r.read()    # was r.content
```